So that a shared transcript could reproduce an API request exactly, Claude Code 2.1.300 began saving three more things about every request: its system prompt, its tools and its parameters. Sharing remains the user's choice. The place where these extra details are written is the local session transcript.